Applications still running a 4.x Claude model can get schema-constrained output if the model is `claude-opus-4-8`, `claude-opus-4-7`, `claude-opus-4-6`, `claude-sonnet-4-6`, `claude-opus-4-5-20251101` or `claude-haiku-4-5-20251001`. Beyond the 4.x group, the same is true of `claude-opus-5-6`, `claude-opus-5-5`, `claude-opus-5`, `claude-sonnet-5-6`, `claude-sonnet-5-5`, `claude-sonnet-5`, `claude-haiku-5-5`, `claude-fable-5-2`, `claude-fable-5-1`, `claude-fable-5`, `claude-mythos-5-2`, `claude-mythos-5-1`, `claude-mythos-5` and `claude-mythos-preview`. The feature that all of these models are listed as supporting is structured outputs on Claude Platform, with separate behavior rules for versions 5.5 and lower and for Claude Mythos Preview.